**Giving a CI job an identity that isn't tied to an employee**

When a deploy pipeline or backend service needs its own identity in a Claude Console organization, an admin creates a service account. Log in first with `ant auth login --profile admin --scope org:admin` and construct the Python SDK client with `profile="admin"`, because an Admin API key (`sk-ant-admin01-...`) doesn't work on these endpoints. A Claude Cookbook example that supplied only a name and description got back an account with the `developer` organization role and an `svac_` ID. The method, in `anthropic>=1.1.0`, is `service_accounts.create()` under `client.beta.organization`.

```python
service_account = client.beta.organization.service_accounts.create(
    name="ci-deploy",
    description="Deploy pipeline",
)
```